**An org chart that nests inside itself**

An HR tool converts a written description of a company into a chart. In the developer's draft schema, each employee holds a list of reports who are themselves employees, team size has a floor of one, and job titles have a length cap.

All three ideas fall outside what Claude's structured outputs (responses or tool inputs held to a JSON schema) support. The unsupported list is recursive schemas, numerical constraints (`minimum`, `maximum`, `multipleOf`), string constraints (`minLength`, `maxLength`) and complex array constraints.

A flat array avoids the recursion: each employee object carries a `name` and a `manager` string, and the application rebuilds the tree. The number and length limits get checked on the client. The Python and TypeScript SDKs do that automatically for Pydantic models and Zod schemas, while a raw schema in `output_config` is sent unchanged.